Someone who works in an Ideals project and wants to search it, manage it or update it while talking to Claude can find a plugin for that job in the Claude marketplace. The plugin is called simply Ideals, and its page has the address claude.com/marketplace/plugins/vdr-ideals, where the final part of the path, vdr-ideals, identifies it among the marketplace's plugins.